A platform engineer is designing background workers that keep a Zoom connection alive, and several of them might try to renew the credentials at the same moment using one saved value. The OAuth guide in the partner-built Zoom plugin, part of Anthropic's knowledge-work-plugins repository, warns against that design. It says to treat the Zoom refresh token, the credential exchanged for a new access token, as single-use, because every successful refresh can return a new refresh token. Three rules follow. Persist the newly returned refresh token atomically with the new access token, so both are saved together. Stop using the old refresh token once a refresh succeeds. Avoid concurrent refresh requests against the same stored token. The refresh request looks like this:

```bash
curl -X POST https://zoom.us/oauth/token \
  -u "CLIENT_ID:CLIENT_SECRET" \
  -d "grant_type=refresh_token&refresh_token=YOUR_REFRESH_TOKEN"
```